**Q: I'm new to all this. We got fewer inquiries this period than last. How big does the drop need to be before Anthropic's growth-pulse skill treats it as a real problem?**

The growth-pulse skill, in Anthropic's small-business plugin, tracks this as lead volume versus the prior period, one of the metrics in its funnel conversion view. Under the default thresholds, lead volume is green when flat or growing, yellow when down 0% to 20%, and red when down more than 20%. Going from 100 leads to 85 is a 15% drop and lands in yellow, while going from 100 to 75 is a 25% drop and lands in red. The skill's thresholds file says these are small-business defaults that should be tuned to your actual targets.